A team running an internal recipe-suggestion service sets request headers in four places: some on the client, some per call, some on a derived client, and some in the container's environment. While moving from the `anthropic` Python SDK 0.x to 1.x, a developer notices that the casing differs between those places and wonders whether every spelling must be made uniform first.

That cleanup is not required. Version 1.x combines `default_headers`, `extra_headers`, `with_options(default_headers=...)` and the `ANTHROPIC_CUSTOM_HEADERS` environment variable with case-insensitive name matching, so `X-Team` and `x-team` count as one header. Most upgrading code needs no edit for this change.

Only two patterns deserve a fix. One is a header spelled in two casings where the code depended on both lines being sent. The other is a header value of type `bytes`, which now raises an error.